`input_schema` declares the arguments of a custom tool (`type: "custom"`, a tool the developer defines) on a Claude Managed Agents (beta) agent. It is an object schema: `properties` names each argument with a type and a description, and `required` lists the mandatory ones. The TypeScript entry below gives `run_tests` one required string argument, `test_path`.

```typescript
{
  type: "custom",
  name: "run_tests",
  description: "Run the test suite",
  input_schema: {
    type: "object",
    properties: {
      test_path: { type: "string", description: "Path to test file" },
    },
    required: ["test_path"],
  },
  permission_policy: { type: "auto" },
}
```